A cache write, the step that stores tool definitions in Claude's prompt cache, is priced with a 25 percent markup over base input pricing. On Claude Platform that markup pays back on the second request that hits the cache. For a high-volume agent, the suggested starting point puts prompt caching on tool definitions first, enabled from the start, ahead of tool search, context editing and programmatic tool calling. Caching lowers the cost of repeated definitions and does not reduce the tokens in context.